A backend developer asks Claude to leave comments on a teammate's pull request and resolve a few threads. Her company's tool policy allows the review tool, yet she is asked for approval every time and suspects a misconfiguration.

The prompts are intended. In third-party (3P) deployments, Claude Desktop v4.29.0 (2026-10-27) changed `managedMcpServers` entries with `server: "github"`, the administrator-provided GitHub connector. The `pull_request_review_write` tool was made to ask before every call, and this covers comment-only reviews and thread resolves too. An allow setting in `toolPolicy` does not remove the question.

Two related rules apply. Where no prompt can be shown, the call is refused. An administrator who wants the tool unavailable can still block it through `toolPolicy`.